The MongoDB Atlas plugin for Claude connects to any MongoDB cluster or Atlas project. Through that connection, a user can run queries and aggregations, inspect schemas and indexes, and read or write documents. All of these operations are requested in natural language. The plugin's marketplace listing describes the connection target broadly, naming both a MongoDB cluster and an Atlas project as things it can connect to.